Non-blocking subagent delegation permits a Claude Fable 5.1 lead agent to keep working while its subagents run, but it does not guarantee that behavior. Even with this setup, Claude Fable 5.1 still often waits for the subagents it has started. The lower average time to completion on coding tasks comes from the runs in which the lead, the agent doing the delegating, carries on with other work.